At a design agency, Dmitri replaced the standard meeting screen in a client's Android app with a branded layout of his own. Testers now report that the new screen is unreliable, and he has to decide what to examine first.

His problem appears as "Custom UI instability" in the Android troubleshooting guide for the Zoom Meeting SDK, part of the partner-built Zoom plugin for Claude in anthropics/knowledge-work-plugins. The guide sets the starting point: validate default UI parity first. For Dmitri, that means checking parity with the default meeting interface before digging into his custom one.

Two further checks follow. He should re-check the ordering of event registration before rendering operations, looking at the sequence in which his code registers for events and begins drawing. He should also guard against null or late user stream references, so that the layout copes when a user's stream reference is missing or arrives late.